`requires_action` is the stop reason to look for when a custom tool call never returns in Claude Managed Agents (beta) on a self-hosted sandbox, where your own workers claim and run session work. A session in this situation shows the status `idle` together with `requires_action`. That pairing tells you the call is waiting on something from your side, and it is the symptom from which to start troubleshooting the unanswered custom tool call.